A front-end engineer has been handed mockups for a racing game's payment screen, and the art director wants every button and panel to follow the design. He needs a checkout whose interface he controls from the client. The Xsolla AI Toolkit plugin for Claude includes `headless-checkout-integration`, a skill that integrates Xsolla Headless Checkout. The listing describes Headless Checkout as a fully customizable, client-controlled payment UI built on a JavaScript SDK, `@xsolla/pay-station-sdk`. Card data in this setup stays isolated in secure iframes. For the engineer, that means the payment interface can be shaped to the mockups from his own client code, while the card details players enter remain inside those iframes. The skill to use is `headless-checkout-integration`, and the package underneath is `@xsolla/pay-station-sdk`.